**Q: Named my MCP server "Équipe Support (prod)". 400 from Claude Sonnet 5.6. Is the name the problem?**

It may well be. In the Claude API's MCP connector, the beta feature (`mcp-client-2025-11-20`) through which Claude calls tools on a remote MCP server, names should be short and contain only ASCII letters, digits, hyphens and underscores. Other names can return a 400 on Claude Opus 5.6 and Claude Sonnet 5.6. Yours has an accented letter, spaces and parentheses, none of which is in that set.

Rename it to something like `support-prod`, and change it in both places, because the `mcp_server_name` in the `mcp_toolset` entry must match the `name` in `mcp_servers`:

```python
mcp_servers=[{"type": "url", "url": "https://example/sse", "name": "support-prod"}],
tools=[{"type": "mcp_toolset", "mcp_server_name": "support-prod"}],
```